**Q: So "setting up" a channel via the Claude Tag API is basically inviting Claude, and afterward I keep referring to it by Slack's ID. Have I got that right?**

Both halves need correcting. Setup accomplishes two things: the channel receives an ID in the Claude Tag API, and its settings are stored. Claude is not added to the channel in Slack by that request.

As for identifiers, Slack's channel ID (such as `C05HJKL6MNP`) is what you send during setup. The response then gives you an `id` like `slch_011CZkZmRt4vNq8sHbYw2KdX`, and that is the one to send when you change Claude Tag settings later, so save it. The API, which configures Claude's behavior as a Slack teammate, is a beta offered only to Claude Enterprise organizations.